**Viewing, setting and clearing a plugin's installation settings**

Installation settings for an organization plugin are addressed by `target`, the final segment of /v1/organizations/plugins/{plugin_id}/installation_settings/{target}. POST on that path updates a setting and gives a `PluginInstallationSetting`; DELETE removes it and gives a `DeletedPluginInstallationSetting`. Without the target segment, a GET lists the plugin's settings as `SyncPageCursor[PluginInstallationSetting]`. The Anthropic Python SDK provides these as `update(target, *, plugin_id, **params)`, `remove(target, *, plugin_id)` and `list(plugin_id, **params)` on `client.organization.plugins.installation_settings`.

```python
settings_api = client.organization.plugins.installation_settings
settings = settings_api.list(plugin_id)
removed = settings_api.remove(target, plugin_id=plugin_id)
```